Before approving a deployment, the infrastructure reviewer for a photo-printing shop's order assistant wants a checklist of how the new Claude safety-data bucket will be configured. His usual template turns on S3 Object Lock, so he needs to spot any differences.

The bucket is for customer-owned storage, part of Enterprise Frontier Safeguards (EFS, in beta) on Claude Platform. Its setup file creates the Amazon S3 bucket with these settings:

* Versioning is on.
* Default encryption uses the bucket's KMS key, named by its key ARN, with S3 Bucket Key on.
* Public access is blocked.
* ACLs are off (`BucketOwnerEnforced`).
* S3 Object Lock is off.

The last item differs from his template. The team can run the setup file as given, or create the resources another way as long as they match the file, which means leaving Object Lock off.